**`mcp.AddTool` (MCP Go SDK)**

`mcp.AddTool` registers a tool, a function that an LLM can call with user approval, on a server built with the Model Context Protocol (MCP) Go SDK. It takes three arguments. The first is the server. The second is a pointer to `mcp.Tool`, which carries the tool's `Name` and `Description`. The third is the handler function that executes the tool's logic, here `getForecast`.

```go
mcp.AddTool(server, &mcp.Tool{
	Name:        "get_forecast",
	Description: "Get weather forecast for a location",
}, getForecast)
```